`client.beta.organization.users.sign_out(...)` takes a single member `id`, as returned by the Admin API's member list, and signs that Claude Enterprise member out on every browser and device. The endpoint is in beta, and the Anthropic Python SDK adds the required beta header. A 200 response holds the member's `user` object, its role and other fields unchanged. The key needs `write:members`.

```python
import anthropic

client = anthropic.Anthropic()

user = client.beta.organization.users.sign_out("user_01AbCdEfGhIjKlMnOpQrSt")

print(f"id: {user.id}")
```